**Advanced file analysis in Chat** is a setting for Claude Desktop on Claude for Government, and turning it off does not remove artifacts. An artifact is an interactive page that Claude writes, and Claude Desktop displays it on the user's device, outside the sandbox. The sandbox is the local virtual machine used for the file-analysis steps in Chat and for code and shell commands in Cowork. Since artifacts are displayed outside it, they stay available with the setting off.